# Worked example: which collector receives a user's traces?

A company runs Office agents, Claude's Microsoft Office add-in, as a direct provider deployment on Amazon Bedrock. It supplies a custom OpenTelemetry collector through all three channels, and one user, Dana, ends up with three different `otlp_endpoint` values.

**Manifest.** The taskpane URL sets `otlp_endpoint` to `https://otel-a.your-domain.com`. It also carries `entra_sso=1`, which the Entra channel requires because it enables token acquisition through Nested App Authentication (NAA).

**Entra ID.** The administrator has registered the keys as Azure Entra ID directory extension attributes and sent a Microsoft Graph PATCH against Dana's user object. Her ID token now includes the claim `extn.otlp_endpoint` with `https://otel-b.your-domain.com`; headers would travel in `extn.otlp_headers`. Azure encodes such values as single-element arrays, and the add-in unwraps them automatically.

**Bootstrap.** The company hosts a bootstrap endpoint, a JSON endpoint that the add-in calls at startup. Its address can come from `bootstrap_url` in the manifest URL parameters or from an Entra `extn.bootstrap_url` claim. Because an Entra ID token was acquired for Dana, the add-in sends it as a Bearer authorization header, which lets the endpoint authenticate her before returning per-user configuration:

```
{
  "otlp_endpoint": "https://otel-collector.your-domain.com",
  "otlp_headers": "Authorization=Bearer <token>"
}
```

**Resolution.** The add-in reads manifest parameters, then Entra claims, then the bootstrap response, and a later value replaces an earlier one. The Entra claim overrides `otel-a`, and the bootstrap response overrides `otel-b`. Dana's traces go to `https://otel-collector.your-domain.com/v1/traces`.